The `first-run` skill is a file at `computer-use-best-practices/.claude/skills/first-run/SKILL.md` in Anthropic's claude-quickstarts GitHub repository. It holds instructions for Claude to guide a new user through their first computer-use agent run with the computer-use-best-practices demo, a macOS-only reference implementation. The walkthrough has three main parts: an environment check, one safe browser-only task, and then opening the trajectory viewer, which shows what the model saw during the run.